**Q: What kind of MCP server benefits most from shipping prompts?**

One with a specific focus area. Prompts, which are pre-written instruction templates that a Model Context Protocol (MCP) server offers to clients, are particularly valuable for servers built around something like document management, data analysis, or code generation.

A focused server can give its users well-tested prompts that use the server's tools effectively. Take a document management server with a `read_doc_contents` tool and an `edit_document` tool. It can offer a prompt that takes a document ID and has Claude get the document, reformat it with proper markdown syntax, and save the changes back. Users get that tested workflow without writing the instructions themselves.